A scheduled cloud task that sits waiting for approval, or completes without using one of its connector tools, is expected behavior after a Claude Team organization turns on Chat and Cowork unified (the unified Claude experience). The same can happen to scheduled tasks running on a member's computer, other than Claude Code routines, once Claude Desktop is up to date. The thing to check is whether the tool is on "Always ask", the policy formerly called "Needs approval".